Picture three linked customers whose Claude API requests stop going through. One has spent up to their cap through your app. Another belongs to an organization that has hit its monthly spend limit. The last has no credit on the account that can pay for these requests. Although the causes differ, Linked billing (beta) refuses all three customers' requests with a single code, `linked_organization_spend_limit_reached`, and on `/v1/messages` it appears in `error.details.error_code`.